**`max_tokens` after leaving Claude Sonnet 4.x or Claude Haiku 4.5**

`max_tokens` limits the length of a response in tokens. Its spelling varies by SDK language:

| SDK | Name |
| --- | --- |
| Java, PHP | `maxTokens` |
| C#, Go | `MaxTokens` |

Values chosen for Claude Sonnet 4.6, Sonnet 4.5, Sonnet 4 or Haiku 4.5 deserve another look on Claude Sonnet 5.6, where the same text produces about 30 percent more tokens, depending on the content. Cost estimates built on the older token counts need the same review.